Match recaps on an amateur-football site are written through the Claude API, and readers open them minutes after the final whistle. To lower the bill, the developer considers queuing all recap requests and sending them together instead of one at a time.

That is batch processing. It counts as a free win, meaning that it lowers what you pay without lowering output quality. "Free" here refers only to quality, though: of all the cost levers, batch adds the most latency. Re-running failed tasks at higher effort, another lever, adds latency as well.

Because this site cares about both spend and speed, the developer should report seconds beside dollars for every lever evaluated. If the delay proves too long for match-day recaps, batching may still suit the site's end-of-season player profiles, which nobody is waiting for.